**One product, customers on different clouds**

A vendor of warehouse planning software reaches Claude through a different platform for each customer. The team has packaged its slotting rules as folders that Claude loads when needed, and the lead developer wants to know where that approach is available and whether it is still in beta.

These folders are Agent Skills, packages of instructions, metadata and optional resources. The feature is stable on four platforms:

- Claude API
- Claude Platform on AWS
- Claude Models on Google Cloud (Anthropic managed)
- Microsoft Foundry (hosted on Anthropic)

Microsoft Foundry carries two conditions. Only Hosted on Anthropic deployments are supported, and the skill version download endpoint (`GET /v1/skills/{skill_id}/versions/{version}/content`) is not supported there. The developer compares each customer's platform with this list and, for Foundry customers, confirms the deployment type before rollout.